The cold-start-interview skill of the litigation-legal plugin (GitHub repository anthropics/claude-for-legal) handles escalation differently by practice setting. For solo and small-firm users without a hierarchy, it reframes authority-ladder questions as "when do you call in outside counsel or a colleague for a second opinion", so escalation means consult, not route for approval. Midsize-firm, large-firm, in-house and government users are asked for the full escalation chain, authority ladder and internal-contacts table. Legal aid and clinic users are routed toward a supervision model: supervising attorney of record, sign-off chain and review-queue mechanics.